The launch-your-agent skill for Claude Code begins each Claude Managed Agents build from a default: one agent, an Opus-class model (Sonnet when speed or cost matters more for the use case), the full toolset, a cloud environment and drafts-only output. The run is kicked off with an Outcome, using `user.define_outcome` with max_iterations 3. Any primitive, such as a connector, memory, a custom tool or skill, or a schedule, goes into v0 (the first version) if the core job needs it and it can be wired now. Everything else is laid out as numbered v1/v2 increments.